A deployment template copied from a sibling service leaves the developer of a sports-recap writer staring at a variable for a token file path. This service has no such file: its code asks the Idira Secure Workload Access (SWA) Agent for the identity token directly.

That design is a token provider, a function handed to the Anthropic SDK that fetches the JWT-SVID (short-lived identity token) for Workload Identity Federation. To point the SDK at the federation rule, the workload sets four variables:

- `ANTHROPIC_FEDERATION_RULE_ID`
- `ANTHROPIC_ORGANIZATION_ID`
- `ANTHROPIC_SERVICE_ACCOUNT_ID`
- `ANTHROPIC_WORKSPACE_ID`

The fifth one in the copied template, `ANTHROPIC_IDENTITY_TOKEN_FILE`, belongs to the file-based setup, where spiffe-helper writes the token to disk or memory-backed storage. The provider setup's list replaces that one. Separately, `SPIFFE_ENDPOINT_SOCKET` tells the SPIFFE client library where the agent's socket is.